Two tickets reach an IT support lead on the same afternoon, both about SSH remote sessions in Claude Desktop that stop while the device downloads the remote server or the engine. One employee has been told `Try again in a few minutes` all day. The other, working from a train, was told to check his internet connection.

The codes under **View details** separate the cases. The first is `[DOWNLOAD_BUSY]`. Because the error keeps coming back, the lead checks whether a proxy limits downloads from `downloads.claude.ai`.

The second is `[DOWNLOAD_FAILED]`, on the card `Check your internet connection or ask your IT team to allow <address>`. The thing to check is the device's connection. The same check applies when the message is `Couldn't prepare the deploy locally` with a network code such as `[ETIMEDOUT]`.